Botify MCP has four batch tools in the tool list on its Claude marketplace page. They are named `batch_run`, `batch_sample`, `batch_status` and `batch_cancel`, and they account for four of the plugin's 24 listed tools. The plugin itself brings a user's GEO and SEO data from Botify into Claude, according to the listing on claude.com.